**The `mcp-tunnel-setup` Job after a failed Argo CD sync**

`mcp-tunnel-setup` is the Kubernetes Job that runs setup for a Claude Enterprise MCP tunnel. When an Argo CD sync fails at setup, read this Job's log first and correct the error it reports:

```bash
kubectl -n mcp-tunnel logs job/mcp-tunnel-setup
```

Next, remove the Job and the other objects the sync left behind. Doing so also discards the log.

```bash
kubectl delete job,sa,role,rolebinding,netpol -n mcp-tunnel \
  --field-selector metadata.name=mcp-tunnel-setup
```

Finally, start another sync. An install that uses a different install name substitutes it for `mcp-tunnel`.